More than 276,000 employees working across 138 countries and territories: those are the figures a November 23, 2026 article on claude.com gave for KPMG, which it described as among the largest professional services firms in the world. The firm's people deliver audit, tax, and advisory services. A large share of the data passing through KPMG is owned by its clients, often ones operating in highly regulated industries, the same article said.